**`Prompt is too long · automatic compaction failed`**

This Claude Code message has the following form:

```text
Prompt is too long · automatic compaction failed: <the underlying error>
```

It means automatic compaction ran on this turn and failed on another error, such as an unavailable model or an authentication failure. Resolve the named error first, because `/compact` fails on the same error until you do. Before v2.1.229, a failed automatic compaction surfaced only `Prompt is too long`, without the cause.